**Q: After turning on streaming for Claude's tool runner, what type am I looping over, and how do I get the assembled message? Python and TypeScript, please.**

In both SDKs, each iteration of the streaming tool runner (beta) returns a `BetaMessageStream`. You iterate it for events, then ask it for the accumulated message, meaning the full message built up from that turn's events. The method name follows each language's style.

Python, with a runner created using `stream=True`:

```python
for message_stream in runner:
    for event in message_stream:
        print("event:", event)
    print("message:", message_stream.get_final_message())
```

TypeScript, with a runner created using `stream: true`, where the call is awaited:

```typescript
for await (const messageStream of runner) {
  for await (const event of messageStream) {
    console.log("event:", event);
  }
  console.log("message:", await messageStream.finalMessage());
}
```